If part of an application's Claude API traffic is charged above the standard rate, a request parameter may be the reason. Certain parameters carry a billing premium whenever a request sets them. To find them, read the code that assembles requests, note any such setting, and look up its rate on Anthropic's Pricing page. Two to search for by name are `speed` and `inference_geo`. Keep the search open to any other parameter that is billed at a premium, because those two may not be all of them.